# Reference card: the advisor thread in a Claude Managed Agents session

An advisor is a model that a session's primary thread consults mid-turn for guidance. In Claude Managed Agents (beta), each consultation runs as a platform-spawned thread named `anthropic.advisor`. Advisor models aren't available on Amazon Bedrock.

| Question | Answer |
| --- | --- |
| Is it in the session's thread list? | Yes |
| `agent` value | `{"type": "advisor", "model": ...}`, holding the model you configured |
| `parent_thread_id` | The primary thread |
| Counts toward the 25-child-thread limit? | No |
| Who can consult it? | The primary thread, never a subagent |
| Shown by `list_agents`? | No |
| Reachable with `send_to_agent`? | No |
| Billing rate | The advisor model's rates |
| Prompt caching | Automatic, with nothing to set |
| Where tokens are reported | The advisor thread's usage and the session's usage totals |
| Session budget | Drawn down at the advisor model's list price |

**Reading the card.** The table separates what your client sees from what the agent sees. Your code finds advisor threads when it lists a session's threads. The agent's own tools for finding and messaging subagents omit the advisor, because it isn't a subagent.

For an agent configured with `"advisor": {"type": "enabled", "model": "claude-opus-5-6"}`, the thread's `agent` reads:

```json
{"type": "advisor", "model": "claude-opus-5-6"}
```

**On size.** A consultation's input is the primary thread's conversation up to that point. One made near the end of a long session therefore uses more input tokens than one made at the start.

**On totals.** Session usage totals already contain the advisor's tokens, so adding the advisor thread's usage on top of them counts those tokens twice.